Mei inherited a script that sends thousands of customer segments to Claude each night to draft campaign suggestions and sales projections. A comment from 2024 says only "picked the middle ground between smart and fast," and she wants to know what the author meant.

The remark matches how Claude 3 Sonnet was positioned. The evaluation set of the Claude Cookbook guide "Retrieval augmented generation" (July 2, 2024, written for older models) described Claude 3 Sonnet as the model with the optimal balance between intelligence and speed for high-throughput tasks, meaning work that comes in large volumes. Sales forecasting and targeted marketing were the examples given, and both are what Mei's script does.

She can record that reasoning in the code comment, naming Claude 3 Sonnet and the 2024 date. The description concerned an older model, so it explains the original choice and says nothing about how current models compare.